Working group Leads in the Model Context Protocol (MCP) project carry duties beyond those they share with interest group Facilitators. A WG Lead drives the group's proposals through the Specification Enhancement Proposal (SEP) process to resolution and escalates blocked decisions to Core Maintainers with clear context. The Lead keeps the group's roadmap, which is the charter's Active Work Items, current and feeds it into the project roadmap. Regularly checking the group's general direction with one or more Core Maintainers and posting the quarterly update are also required.